On Claude Platform on AWS, a Workspace's `external_key_id`, the field that names its customer-managed encryption key, holds the key's ARN when the key is an AWS KMS key. The organization's own key must be a single-Region key in the same Region as the Workspace. If that key is outside the Workspace's AWS account, it can be attached only by updating an active Workspace. Validation against the Workspace takes place when the key is attached, so a key-policy problem is reported as an error on that request. The Anthropic Terraform provider's `anthropic_workspaces` data source returns the field as read-only.